**Tier 1, Tier 2 and Tier 3 in SEP-1730: the purpose of each**

SEP-1730 (SDKs Tiering System), a Model Context Protocol (MCP) proposal created 2025-10-29 and now Final, defined three tiers for MCP SDKs and gave each one a separate job. Tier 1 ensures that users have a well supported, fully featured SDK. Tier 2 provides a clear pathway for SDKs that are improving. Tier 3 allows experimentation without creating barriers to entry. Those three purposes were the proposal's stated answer to why it settled on three tiers.